**Q: Is one blended eval score across all our traffic enough for the summary of a preserved-thinking migration on Claude Mythos 5.1?**

No. The three-arm protocol for the Claude API reports results per traffic class. For each class, set three things next to each other: the eval scores of all three arms, the token usage, and the two drop counts.

Arm 1 is today's harness. Arm 2 is that same harness with `drop_block` set, so the API drops `thinking` blocks that an edit to earlier history invalidated instead of failing the request. Arm 3 is the fixed harness, also with `drop_block`. Count drops as new blocks per conversation, because a stale block fails again on every later request that replays it.